**I'm new to certificates. To set up an MCP tunnel on Claude Platform, do I upload my private key along with the CA cert?**

Upload only the certificate. The Claude Console rejects private-key material, along with any content that isn't a BEGIN CERTIFICATE block. To register the certificate authority (CA) certificate:

1. On the tunnel's detail page, scroll to **Certificates** and click **Add certificate**.
2. Click **Choose file** and select a `.pem`, `.crt` or `.cer` file, drag the file onto the text area, or paste the PEM block. The file must be 8 kB or smaller.
3. Click **Add certificate**.

The certificate's fingerprint and expiry then show in the list, and the slot count on the section header increments. Managing certificates takes the admin role, and MCP tunnels are in research preview.